**Q: How do you test the tester? In the Claude Code Migration Kit, what shows that the parity harness actually works?**

The 00b judge-setup prompt validates the harness, called the judge, with two runs against known answers. First the full harness runs against the original code and must pass clean. Any failure there is a bug in the judge, because the original code is the spec.

Next it runs against deliberately broken original code. A handful of behaviors are mutated by hand, such as flipping a comparison, dropping an error path or changing an output format, and the judge must fail on each one. The prompt calls a judge that misses breakage "a green light wired to nothing." The report shows N/N passing on the original and one caught failure per injected mutation.